**`.claude/settings.json` and `~/.claude/settings.json` for Claude Code hooks**

`.claude/settings.json` is the location for project hooks in Claude Code, and `~/.claude/settings.json` is the location for global hooks. If you edited a settings file and the `/hooks` menu shows no hooks configured, confirm that the file is in the correct one of these locations. Also verify that its JSON is valid, because trailing commas and comments aren't allowed.